Getting a formatted rich text document out of markdown content is one of the jobs described on a Claude marketplace listing. The listing belongs to Goodnotes, which claims to render markdown in this way. Among its three tools, the one that mentions markdown by name is `create_markdown_text_document`.